**Who invokes which custom Claude Code skill**

Database projects, test suites, component libraries, PR workflows, releases and onboarding each have a suggested skill that only the user invokes: create-migration with a validation script, gen-test with example tests, new-component with templates, pr-check with a checklist, release-notes with git context, and setup-dev with a prereq script. Code style gets project-conventions, which only Claude invokes. API routes get api-doc, built with an OpenAPI template and open to both. These are skills to create, as suggested by `claude-automation-recommender` in the claude-code-setup plugin.